Pulling only the answer text out of an event-by-event Claude API stream means recognizing text blocks among thinking blocks and tool use. With the Anthropic Python SDK, a text block begins when a `content_block_start` event reports `event.content_block.type` as `"text"`. Its words then come in `content_block_delta` events marked `"text_delta"` in `event.delta.type`, and the string to keep is `event.delta.text`. The loop below runs inside a `with client.messages.stream(...) as stream:` block.

```python
answer = ""
for event in stream:
    if event.type == "content_block_delta":
        if event.delta.type == "text_delta":
            answer += event.delta.text
```